How large is a plain-text Claude request made of a one-line system prompt and a greeting? Python code can ask the Claude API directly. It creates a client, supplies the model, system prompt and user message, and prints the response as JSON:

```python
client = anthropic.Anthropic()
response = client.messages.count_tokens(
    model="claude-opus-5-6",
    system="You are a scientist",
    messages=[{"role": "user", "content": "Hello, Claude"}],
)
print(response.json())
```

```json
{ "input_tokens": 14 }
```

The estimate of 14 was measured for `claude-opus-5-6`. The Python SDK method doing the work is `client.messages.count_tokens`, which calls the token counting endpoint.